# Worked example: one agent, two internal MCP servers

A team builds a Claude Managed Agents agent (beta on the Claude API and Claude Platform on AWS, header `managed-agents-2026-04-01`). Its self-hosted sandbox worker connects to two Model Context Protocol (MCP) servers on the company network and wraps their tools as custom tools, which the worker itself runs. The orders server has 140 tools and the wiki server has 120. Both have a tool named `search`, and the wiki server also has one named `read`.

**Counting entries.** The agent's `tools` array accepts no more than 256 entries, with one per wrapped tool and one for the built-in toolset. The total here is 140 + 120 + 1 = 261, which is five too many. The team leaves out wiki tools that the agent has no use for and declares 60, giving 140 + 60 + 1 = 201.

**Resolving `search`.** Custom tool names must be unique within the agent, so both tools cannot keep that name. The remedy is to define the wrapper by hand under a prefixed name and have it call the server's original tool name. The team writes two:

| Declared name | What the wrapper calls |
| --- | --- |
| `orders_search` | `search` on the orders server |
| `wiki_search` | `search` on the wiki server |

**Picking the prefix.** A first idea, `mcp__wiki_search`, is invalid because `mcp__` is reserved, as is `ant__`. A second, `wiki.search`, fails because names are limited to letters, digits, underscores, and hyphens, at 1–128 characters.

**Handling `read`.** No other server uses this name, but a custom tool may not share a name with a built-in agent tool, and `read` is one, as is `bash`. The team renames it `wiki_read`.